Dynamic workflows in Claude Managed Agents are for jobs that use more than one agent or have many pieces. Examples include reviewing hundreds of documents, cross-checking many sources, and repeating the same step across many items. Enabling them takes two additions to the agent config. One is a line in the system prompt saying which kinds of tasks call for a workflow run, and the other is this setting:

```yaml
multiagent: {type: "multiagent_20261001", workflows: {type: "enabled"}}
```